**`claude-agent-sdk` (Python package)**

`claude-agent-sdk` is the pip package name of the Claude Agent SDK for Python. It needs Python 3.10 or later. The name changes slightly in code: pip uses hyphens, while the import statement uses underscores, `claude_agent_sdk`.

```bash
pip install claude-agent-sdk
```

```python
from claude_agent_sdk import query
```

After installation, names such as `query` and `ClaudeAgentOptions` come from that module.